The `bedrock-mantle` retention-mode check, which AWS's data retention guide calls "Check a model's effective mode and allowed modes", reports which data retention modes a model allows. It doesn't find every model. While you set up zero data retention (ZDR) for end customers on Amazon Bedrock, a model that the check can't find might be one that Amazon Bedrock offers only on its other endpoint, `bedrock-runtime`, where this check doesn't exist. The answer for that model comes later: once the account's retention mode is `none`, you send the model a test request.